**Q: I rewrote my prompt with more detail. What's a sensible first check before I trust it in my Claude Platform app?**

Send the new prompt with several inputs from your app, then read each of Claude's replies as raw text, so you can see every character your app would send. Look for the faults you set out to fix. Typical ones are Markdown your app can't show (asterisks for bold, hyphens for lists), a blank nobody fills in, such as "[phone number]", or a detail your users shouldn't see. If a fault is still there, find the question the prompt leaves open and answer it. This check has a limit: a few replies can't show performance across all your inputs, which takes an eval.